After trying the sample sales analysis, a bike shop owner who writes a little Python wants a report on her own repair records, without rebuilding everything.

The Claude Cookbook data analyst flow on Claude Managed Agents has four parts: a reusable environment (container template) and agent (model, prompt, tools), a session that mounts the CSV, a live event stream, and a downloaded HTML report. To analyze other data, she swaps in her file at the upload step and re-runs from there:

```python
from pathlib import Path

DATA_PATH = Path("repairs.csv")
with DATA_PATH.open("rb") as f:
    dataset = client.beta.files.upload(file=(DATA_PATH.name, f, "text/csv"))
```

The environment and agent, created earlier, stay as they are. The later steps create a new session, send the task as a `user.message` event, stream until `session.status_idle` and download `report.html`. The sample task text lists e-commerce columns, so hers should describe her own.